**Where does Claude get the actual structure of a lesson from in Anthropic's K-12 lesson planning skill? The main file seems light on it.**

It comes from the subject reference file. In the k12-lesson-plan-creation skill, Step 3 (Build the lesson) sends Claude to the build section of the file loaded for the subject, such as `references/math.md` or `references/science.md`. That section handles four things: curriculum branching, grade-band structure, section structure, and non-negotiables. While following it, Claude also has to respect the skill's copyright guardrail, which bars reproducing curriculum student-facing text verbatim.